"You put us in the driver's seat," Uber CISO (Chief Information Security Officer) Philip Martin told Anthropic in an October 13, 2026 interview, adding that the design walkthrough showed Uber's feedback had been heard. He regards safe and effective use of the models as a responsibility Uber and Anthropic share. By his account, Uber controls its data, the risk mitigation, and what it does after a safeguard is triggered. The design he was describing is Anthropic's Enterprise Frontier Safeguards.